While reviewing a draft company profile, a vice president notices that the lower blocks are taller than the upper ones and asks whether something slipped. Nothing did, if the slide follows the first-page layout of the fsi-strip-profile skill, from the investment-banking plugin in Anthropic's anthropics/financial-services repository.

That layout divides a slide of 10 by 7.5 inches into four quadrants, with positions given in inches. All four share a width of 4.7. The left column begins at x=0.3 and the right column at x=5.0. The heights differ by row: the top two quadrants start at y=0.6 and are 3.0 inches tall, while the bottom two start at y=3.7 and are 3.5 inches tall, ending at y=7.2. The taller bottom row holds the key financials on the left and the stock or recent developments content on the right.